**We're on the Claude Team plan and I can't find any option to upload my custom skill. Is this a bug?**

More likely it's an organization setting. You can upload a custom skill to your own account in claude.ai or the Claude desktop app, but Team and Enterprise plans add conditions. Skills have to be turned on, and the organization's toggle named **User-created skills** or **Members can create plugins** must be on too. If that toggle is blocking uploads, the upload choice simply doesn't appear, and you need to ask an Owner to change the setting. Enterprise members with custom roles also need one role that includes **Create skills**.